# How to find where Claude Code keeps your login

The storage location of Claude Code credentials depends on the operating system and on one environment variable.

**Step 1: check `CLAUDE_CONFIG_DIR`.** If this variable is set, `.credentials.json` lives under the directory it names, and the default paths below don't apply. That includes the fallback file written on macOS. The macOS Keychain entry is keyed to the directory as well, so sessions with different `CLAUDE_CONFIG_DIR` values read different entries.

**Step 2: look up the default for your platform.**

| Platform | Location | Protection |
|---|---|---|
| macOS | macOS Keychain | Encrypted |
| macOS, when the Keychain rejects the write | `~/.claude/.credentials.json` | File mode `0600` |
| Linux | `~/.claude/.credentials.json` | File mode `0600` |
| Windows | `%USERPROFILE%\.claude\.credentials.json` | Inherits the access controls of the user profile directory, which by default restrict it to your user account |

**Step 3: on a Mac, consider whether the fallback applied.** The Keychain can reject a write, for example when it is locked in an SSH session. Claude Code then saves the login to the same file storage it uses on Linux. One kind of login has no such fallback: a Claude Console login that creates an API key fails until the Keychain is writable.

**Step 4: change the stored login with commands.** Claude Code maintains `.credentials.json` through `/login` and `/logout`, typed at the Claude Code prompt. If what you want is to send requests through a custom API endpoint, leave the file alone and set the `ANTHROPIC_BASE_URL` environment variable.